Two values go in and one comes out when a platform registers an end customer for Enterprise Frontier Safeguards (EFS) on Claude Models on Google Cloud (Google managed). EFS is in beta, or Preview in Google Cloud's terms. To create the profile, the platform supplies the ID of the eligibility list it matched the customer against, which begins with `elst_`, along with its default workspace's ID. What it gets back must be kept, because that customer's requests carry it from then on: the user profile ID, recognizable by its `uprof_` prefix.